**`count-tokens:rawPredict` on Google Cloud (Google managed)**

`count-tokens:rawPredict` is the ending of the URL for Claude token counting on Google Cloud (Google managed). This route does not end in `/v1/messages/count_tokens`. The host is `aiplatform.googleapis.com`, the project comes from `$ANTHROPIC_VERTEX_PROJECT_ID`, and a POST request to the address below asks for the input token count of a Message without creating it:

```
https://aiplatform.googleapis.com/v1/projects/$ANTHROPIC_VERTEX_PROJECT_ID/locations/global/publishers/anthropic/models/count-tokens:rawPredict
```